**Q: I'm new to this. I mentioned the bot from the Slack × Claude Managed Agents quickstart twice, and the second time it had no idea what I'd said earlier. Does every mention start over from scratch?**

Yes, and that is the documented behavior. In the webhook bridge at `managed-agents/slack` in the anthropics/claude-quickstarts repository, each Slack @mention starts a fresh Managed Agents session, so the agent has no memory across turns. The mention arrives at `/slack/events`, the bridge calls `sessions.create`, and the reply is posted to the thread once that session goes idle. The production notes in the quickstart's `skill.md` describe the change needed for threaded conversations: cache `thread_ts → session_id` and send follow-ups with `sessions.events.send` instead of `sessions.create`.